MCP connections let Claude access an organization's systems directly. Claude Academy's workflow improvement planner for Claude.ai advises enabling them before working with Claude on solutions whenever the workflow pulls data from Google Drive, coordinates through Gmail, or checks Google Calendar. Claude can then design workflows that reach those systems and do not require manual file exports. The MCP directory shows the connections available for nonprofit tools.